`--lock-to-account <id>` pre-locks the Claude Code self-hosted runner to one account at startup, instead of letting it lock on its first session. It accepts an email address or a `user_...` ID in the environment's organization, and `SELF_HOSTED_RUNNER_LOCK_TO_ACCOUNT` is its environment variable. A pre-locked runner never picks up Claude Tag channel sessions, which have no account. The runner executes Claude Code cloud sessions on your hosts in self-hosted environments, in public beta on Team and Enterprise plans.

```bash
claude self-hosted-runner --environment-secret-file /etc/runner/secret \
  --lock-to-account dev@example.com
```